**Q: I found SEP-1034 while reading about MCP elicitation. Can I build against it as the spec?**

Use it for background only. SEP-1034, titled "Support default values for all primitive types in elicitation schemas", is a Standards Track proposal for the Model Context Protocol (MCP). Tapan Chugh created it on 2025-07-22, and its status is Final. A Final SEP is kept as a historical record of the design at the time it was accepted, so anything that changed in the protocol after finalization does not appear in it. For authoritative requirements, go to the current MCP specification and its changelog. SEP-1034 remains useful for understanding why elicitation, the mechanism that lets tools ask for information on demand, gained default values.